**Q: Which p5.js build does the algorithmic-art skill load, and how is the page skeleton laid out?**

It loads p5.js 1.7.0 from cdnjs. In the anthropics/skills repository, the algorithmic-art skill's single-artifact structure keeps styling in an inline `<style>` block and gives the body two divs, `canvas-container` and `controls`. All p5.js code goes in one inline `<script>`: parameter objects, classes, functions, `setup()`, `draw()` and UI handlers. A trimmed version of the structure:

```html
<head>
  <script src="https://cdnjs.cloudflare.com/ajax/libs/p5.js/1.7.0/p5.min.js"></script>
  <style>
    /* All styling inline - clean, minimal */
  </style>
</head>
<body>
  <div id="canvas-container"></div>
  <div id="controls">
    <!-- All parameter controls -->
  </div>
  <script>
    // ALL p5.js code inline here
  </script>
</body>
```